Halfway through a call about repaving a parking area, the customer tells the paving contractor, offhandedly, roughly what the previous job cost. The contractor barely notices and later wonders whether the customer said anything about money at all.

The proposal-builder skill in Anthropic's Small Business plugin tells Claude to search call transcripts for exactly such remarks, which it calls budget signals. Its discovery extraction reference gives the example "Last time we paid around 8" and describes it as "the most valuable sentence in the transcript." The remark has a fixed place in the nine-line job summary that the skill produces for every input:

```
Budget signal: <anything said about money>
```

The line is defined broadly, so a passing mention of a past price qualifies just as a stated budget does.